OnePay, the Claude marketplace integration that connects Claude to a user's OnePay accounts, includes five tools whose names end in `_summary`. They are `get_credit_card_summary`, `get_pay_later_summary`, `get_invest_summary`, `get_crypto_summary` and `get_rewards_summary`. Four of the names match OnePay account types (Credit Card, Pay Later, Invest, and Crypto), while the fifth refers to rewards.